Say you want to rename the `research-ci` service account that your deploy rule points at. With the Anthropic Terraform provider, the rename means a replacement account, and the old one can't be archived on the Claude API while the federation rule still has it as a target. To handle this case, give the `anthropic_service_account` resource this block: `lifecycle { create_before_destroy = true }`.